**Number of tunnel clients per MCP tunnel in Claude Enterprise**

*Max is four clients, so I'm planning four pods for our tunnel. Any reason not to?*

Plan for three at most. A tunnel does allow 4 tunnel clients at a time, with each pod or host that runs the tunnel stack counting as one. However, a change can add a client, so an install with four would rise to five.

Exceeding 4 may not fail right away. A tunnel client can connect successfully at first and then get refused when it reconnects later.

The count applies to the whole tunnel, across all your clusters and hosts. Two pods in one cluster and one separate host already make three.